Floot is a plugin in the Claude marketplace for building and hosting websites and mobile apps. Its listing sums it up in one line: "Build and host websites and mobile apps using your own Claude subscription." Claude does the building, and the code it writes goes into a Floot project. The plugin covers both halves of the job, making the app and putting it online.